Where could a developer get test cases for a new prompt without composing each one? Starting July 9, 2024, Anthropic's Developer Console offered an answer, because it could use Claude to create them automatically. A developer refining a summarization prompt, for example, could ask for test cases for that prompt in the console. This capability was automatic test case generation.